An insurance quoting team is retiring a Kubernetes deployment that connected Claude to its rating tools. The engineer who installed it has left, and nobody remembers how it was set up or which stored secrets need deleting.

In a Helm deployment of MCP tunnels on Claude Platform (research preview), the Secrets depend on the setup path. With programmatic access, the setup component created a single Secret named after the release, here `mcp-tunnel`. Without programmatic access, the operator created `mcp-tunnel-token` and `mcp-tunnel-cert` by hand.

One command deletes whichever of them exist:

```bash
kubectl -n mcp-tunnel delete secret \
  mcp-tunnel mcp-tunnel-token mcp-tunnel-cert \
  --ignore-not-found
```

Because all three names are listed along with `--ignore-not-found`, the team doesn't need to work out the original path. This is the final teardown step, after uninstalling the release and archiving the tunnel.